Both the Discord community at https://www.anthropic.com/discord and the support team at https://support.claude.com/ are places to bring questions about Claude. Anthropic offers these two channels to developers integrating Claude into applications and to users trying Claude for themselves. They are distinct from claude.ai, which is the site for chatting with Claude.